`web_fetch` fetches content from a URL and `web_search` searches the web, and each is disabled by its own `configs` entry in Claude Managed Agents (beta). With both entries set to `"enabled": false`, the agent loses the two built-in web tools and keeps the rest of `agent_toolset_20260401`, namely `bash`, `read`, `write`, `edit`, `glob` and `grep`.

```json
{
  "type": "agent_toolset_20260401",
  "configs": [
    { "name": "web_fetch", "enabled": false },
    { "name": "web_search", "enabled": false }
  ]
}
```